`client.getChatClient()` returns the object that handles in-session chat in the Zoom Video SDK for Web. According to the Zoom plugin's video-sdk/web skill, its `send()` method messages everyone and `sendToUser()` sends a private message to one user ID. Incoming messages arrive through the `chat-on-message` event, whose payload has `sender.name` and `message`.

```javascript
const chatClient = client.getChatClient();

// Send to everyone
await chatClient.send('Hello, everyone!');

// Send to specific user
await chatClient.sendToUser(userId, 'Private message');

// Receive messages
client.on('chat-on-message', (payload) => {
  console.log(`${payload.sender.name}: ${payload.message}`);
});
```